**Claude-initiated code review on Bedrock, Vertex AI, Foundry and the gateway**

Teams running Claude Code on Bedrock, Vertex AI or Foundry, or connecting through the Claude apps gateway, could see Claude begin a code review on its own initiative after the August 25, 2026 release. The same applied to users who had switched off telemetry or non-essential traffic. The command involved was `/code-review`, and Claude Code 2.1.246 was the version that extended its self-started use to all of these cases.